# Scheduled deployments in Claude Managed Agents

A session in Claude Managed Agents is normally created by a `sessions.create` call. A **scheduled deployment** replaces that call with a clock: it runs an agent on a recurring cron schedule, and every time the schedule fires, a new session is created autonomously. The feature is in beta under the `managed-agents-2026-04-01` header. It suits work with a predictable cadence, such as nightly triage, weekly compliance scans and hourly monitors.

Because no caller is present at firing time, the deployment carries everything the session will need. That bundle has three parts.

**The session's ingredients.** These are the agent, the environment and, optionally, files, GitHub repositories, memory stores and vaults. Two fields are mandatory: `agent` and `environment_id`. Both have the shapes they have in `sessions.create`, so values that already work for creating a session carry over unchanged.

**The opening events.** The `initial_events` list kicks off each run. It needs at least one starting event, and either of two types qualifies: a `user.message` or a `user.define_outcome`.

**The timetable.** The `schedule` object pairs a cron `expression` with a `timezone` given as an IANA identifier:

```json
{
  "type": "cron",
  "expression": "0 20 * * 5",
  "timezone": "America/New_York"
}
```

This example fires on Fridays at 8:00 PM New York time. One minute is the finest granularity a schedule supports, so a cadence measured in seconds cannot be expressed.

A weekly scan therefore needs one deployment, created once. It names the scanning agent and its environment, holds the instruction that starts the scan, and produces a new session each Friday.